**After we roll out LLM gateway single sign-on, what will staff see in Claude Desktop? Will they have to log in every time they open it?**

They won't. The next time a user opens Claude Desktop after deployment, a **Sign in with your organization** button appears. In the browser-based setup, it opens your organization's sign-in page, such as your Microsoft Entra page, in their browser.

After that, Claude Desktop keeps the user signed in and refreshes the token in the background. A new sign-in is needed when the session is revoked or when it expires under your tenant's policy. In those cases the app displays a **Sign in again** prompt, which reopens the sign-in page in the browser.